So that a law clinic student starts where the supervisor's precedent starts, Anthropic's legal-clinic plugin puts matching clinic files at the top of a research roadmap. A match is any item listed under `## Seed documents` in the plugin's CLAUDE.md with a filename or purpose that fits the research area. Claude is to give its name, its relevance to the question, its likely coverage and the points that still need outside research. Such files come first but do not replace statutes, case law areas, secondary sources or search terms. The `research-start` skill titles this block "Seed documents to read first".